Sofia's internal help tool shows a conversation with the latest exchange at the top. At the moment she downloads the messages, which begin with the very first one, and reverses the list in her own code.

The Claude Compliance API can do that sorting for her. Its Get chat messages endpoint, `GET /v1/compliance/apps/chats/{claude_chat_id}/messages`, has an `order` query parameter that sets the sort direction for messages within the response. It takes two values: `asc` returns the oldest messages first, and `desc` returns the newest first. Because `asc` is the default, a request with no `order` reads from the start of the chat, which is what Sofia was seeing.

```
GET /v1/compliance/apps/chats/claude_chat_abc123/messages?order=desc
```

With `order=desc`, she can delete her reversing step.